**Q: A colleague told me Metaview's Claude plugin has only a single tool for sequences, manage_sequence. Is that accurate?**

That count is too low. The Claude marketplace listing for Metaview, a recruiting platform, names five sequence tools, and `manage_sequence` is one of them:

```
list_sequences
manage_sequence
list_sequence_candidates
manage_candidate_sequence
find_candidate_in_sequences
```

Three of the five also refer to candidates in their names: `list_sequence_candidates`, `manage_candidate_sequence` and `find_candidate_in_sequences`. The plugin additionally includes `list_send_on_behalf_permissions`, which comes last in the list, directly after the sequence tools. Together these six make up part of the 16 tools on Metaview's listing.